When a new hire at an event-ticketing startup is denied access to the case files in S3, a colleague suggests editing the bucket's deployed template or granting access to the whole bucket. Neither is right.

For Enterprise Frontier Safeguards (EFS, in beta) customer-owned storage on Claude Platform, read access to Transcripts and Safety Cases comes from your own users' IAM policies. Nothing the setup file creates has to change. Allow these three things:

- `s3:GetObject` under `transcripts/`, `review-cases/`, `review-responses/`, `review-summaries/`, and `review-notices/`
- `s3:ListBucket` on the bucket, with an `s3:prefix` condition restricting it to those five prefixes
- `kms:Decrypt` on the bucket's encryption key

Keep S3 access off every other prefix in the bucket. These permissions cover reading only; earlier versions and writing responses need further ones.